**Orientation for a customer's review team: what your EFS bucket contains**

Your organization uses a platform built on Claude Platform and holds its own bucket under Enterprise Frontier Safeguards (EFS). Reviewing your organization's Safety Cases is your team's job. These notes describe what you will find in the bucket.

**Data you can't read.** Sealed Safety Data holds the platform's prompts and instructions from your traffic. It is stored in your bucket, but it is encrypted, and your team can't read it.

**Data you can read.** Safety Cases and Transcripts are readable, and they show part of the platform's text. A Transcript is a readable copy of prompts and responses.

**When a Transcript appears.** The bucket receives one only for a request that leads to a Safety Case. If you look for a request that led to no Safety Case, you won't find a Transcript for it.

**What a Transcript shows.** Expect Claude's responses, tool calls paired with their results, and user messages. A user message may contain words that nobody at your organization typed, because text the platform adds to user messages is displayed too.

**What a Transcript omits.** On Claude Platform you may see a tool being called without seeing how it was defined. Tool definitions and MCP server definitions are left out, as are the system prompt and output schemas.

**What the platform has been warned about.** A customer who holds the bucket and sends requests might infer text that the platform adds, tool definitions included, even with no Safety Case. Platforms are advised to keep secrets out of that text.